# Replaying a saved OpenAI chat log against Claude

Suppose a support bot's logged conversations are stored in Chat Completions format, and you want to send them to Claude through Anthropic's OpenAI SDK compatibility layer, which lets an official OpenAI SDK call the Claude API for testing. One log holds these entries in order:

1. `system`: "You answer billing questions."
2. `user`: a plain string, with a `name`
3. `assistant`: `tool_calls` for an invoice lookup
4. `tool`: the lookup result with its `tool_call_id`
5. `developer`: "Keep replies short from here on."
6. `user`: a `file` content part holding a receipt

Entries 1 and 5 are merged. The layer pulls every system and developer message out of its position, joins them with one `\n`, and sends the result as the top-level `system` field before all messages:

```text
You answer billing questions.
Keep replies short from here on.
```

The phrase "from here on" has lost its place in the conversation, and any `name` on those two roles is ignored.

Entry 2 goes through, without its `name`. Entry 3 works because assistant `tool_calls` are fully supported, as are `function_call`, string content and `text` parts. Assistant `refusal` parts and the `audio` and `refusal` fields are ignored. Entry 4 works too: the `tool` role supports `tool_call_id`, strings and `text` parts, and ignores `name`.

Entry 6 breaks the replay. A user content part of type `file` or `input_audio` returns a 400 error, so filter such logs out.

Before judging the answers, look at the prompt. Wording that was adjusted extensively for OpenAI is probably tuned to OpenAI in particular, so consider reworking it with Anthropic's Prompting best practices guide.